A new hire on a smart-home support product is asked to explain at standup how the team's daily agent review moves from raw sessions to alerts. He assumed that Claude itself shuts agents down, and his draft is wrong.

On a self-hosted Claude Managed Agents server, a risk detection check involves three participants: the team, the server, and Claude. For each new or changed session, it goes like this:

1. The server sends the session and the agent's setup to Claude.
2. Claude sends its findings back to the server.
3. If automatic pause is turned on, the server pauses agents that have several high-risk sessions.
4. The server gives the team the results and alerts.

The pause is therefore the server's action, and it happens only with automatic pause on. The review itself is a call to Claude Haiku 5.5.